A warehouse developer gives Claude a tool that looks up shipments by tracking number. When a number doesn't exist, he wants the model to be told that the lookup went wrong, and he doesn't want this treated as a failure of the library.

The Anthropic C# SDK has a type for this, `BetaToolError`. It isn't a failure. It is the signal that a tool implementation throws so that the tool runner, found in the `Anthropic.Helpers.Beta` namespace, returns `is_error: true` content to the model. For that reason it is deliberately outside the `AnthropicException` family, the base of what the SDK throws on its own behalf. In his lookup code, the developer throws `BetaToolError` at the point where no shipment matches, and the tool runner passes the result to the model as content marked `is_error: true`.